How does an auction house know that its agent's lot descriptions are finished? Each one should give dimensions, materials, condition and an estimated date, yet the agent sometimes declares the job done with a field missing. A cataloguer currently rereads every entry and sends the incomplete ones back.

An outcome in Claude Managed Agents automates that loop. It is a target result for a session, and it comes with a rubric, the criteria that the work is judged against. The checking is done by a separate grader, not by the agent that wrote the descriptions. The grader uses the rubric to check the agent's work until the target is met. The auction house would state complete lot descriptions as the target and put the four required details in the rubric.